**Q: Where do I set up webhooks for Claude Managed Agents? I figured I could grab the secret later when I deploy.**

Registration is a one-time step in the Console under Settings → Webhooks, but don't wait on the secret. The signing secret, which starts with `whsec_`, is shown only once, at creation. Copy it into your secrets manager right then and have your server load it from there; it is what your handler uses to verify incoming webhook requests.

For human-in-the-loop work, register for `session.status_idled`, which signals that an agent is done or waiting on a tool result. If your sessions run with a budget, also register for `session.budget_reached`.